Every round of prompt edits on a veterinary symptom-triage bot ends the same way: the developer pastes scores into a spreadsheet and colors the cells by hand. He would like a page he can click through instead.

The claude-api skill's `/claude-api hillclimb` workflow, which runs an eval, changes something and runs it again, regenerates an HTML report each round. A report builder is run with `node` or `bun` on the flow directory, `.claude/hillclimb/<flow>/`, where the run's results are kept. If `shared/evals/report/build-report.mjs` (the full viewer) is on disk, that is the one to use. Otherwise the fallback is `shared/evals/report/build-report-lite.mjs`. Both paths are relative to the skill's base directory.

```bash
node <skill-dir>/shared/evals/report/build-report.mjs .claude/hillclimb/<flow>/
# when the full viewer is not on disk:
node <skill-dir>/shared/evals/report/build-report-lite.mjs .claude/hillclimb/<flow>/
```

The build runs after the round's eval runner has exited.